`include_inherited` is an optional Boolean on the Anthropic Terraform provider's `anthropic_beta_claude_tag_slack_channels` data source. Claude Tag settings can come from the channel or from settings levels above it. With `include_inherited = true`, each item's `settings` holds what applies in the channel once those higher levels are taken into account, and every member of `sources` names the level a value comes from. With `false`, or with the argument left out, `settings` holds what each channel itself stores.

```hcl
data "anthropic_beta_claude_tag_slack_channels" "example" {
  slack_workspace_id = "T0123ABCD"
  include_inherited  = true
}
```